Claude Sheets is Claude's spreadsheet feature, in which a request for a tracker, budget or financial model produces a working sheet with tabs and formulas. Anthropic announced in the Claude changelog that it had become generally available, in an entry titled "Claude Sheets is now generally available." The entry said the feature was rolling out on all plans, and it named the Free plan specifically as one of those included.